Two requests land on the backlog of a Go team that runs a real-estate listing writer built on Claude. One engineer wants a piece of shared code to run around each outgoing request. Another wants the calls to go through an HTTP client that the team constructs itself.

The Anthropic Go SDK has one option for each. `option.WithMiddleware` adds request middleware, which suits the first engineer. `option.WithHTTPClient` replaces the default `http.Client`, which suits the second:

```go
client := anthropic.NewClient(
	option.WithHTTPClient(&http.Client{}),
)
```

Replacing the client also matters for slow responses. The SDK's default HTTP client waits at most 10 minutes for the response headers, even when a request timeout is set. To wait longer, the team sets `option.WithRequestTimeout()` and also passes its own client with `option.WithHTTPClient()`.